Burned before by libraries that reshuffled everything each release, a developer of a genealogy app wrapped every Claude call in layers of adapters and budgeted days for each update of the client library. He wonders whether that much caution is warranted.

The Anthropic C# SDK treats backward compatibility as a serious commitment, with the aim that developers can count on a smooth upgrade. Its `Anthropic` package generally follows SemVer numbering (major.minor.patch), and requests move to a new Claude API version only through a new major version of the SDK.

The commitment has limits. Some backward-incompatible changes may still come out as minor versions: those to technically public internals not meant or documented for external use, and those not expected to affect the vast majority of users. He can reasonably rely on documented calls such as `client.Messages.Create` and keep a test pass for each update.